**`tool_choice` set to `auto` needs a detailed prompt**

`tool_choice={"type": "auto"}` is the Claude API setting that lets Claude decide whether to call any of the tools supplied with a request, and it is the default when working with tools. The Claude Cookbook "Tool choice" notebook, whose Python examples run on Claude Haiku 5.5 (`claude-haiku-5-5`), warns that Claude can often be over-eager to call tools in this mode. Time spent on a detailed prompt is therefore important, because the prompt helps Claude determine when a tool call is appropriate and when it is not.